`client.messages.stream(...)` plus two nested `match` statements make up a full Anthropic Python SDK program that streams a thinking summary from Claude Opus 5.6 and then the answer. Each block gets a printed label when it starts. Summary pieces (`thinking_delta`) and answer pieces (`text_delta`) print as they arrive. On this model the summary comes after the reasoning ends, so it prints after a pause.

```python
client = anthropic.Anthropic()

prompt = "Is 30% off $90 cheaper than $25 off $90?"

with client.messages.stream(
    model="claude-opus-5-6",
    max_tokens=16000,
    thinking={"type": "adaptive", "display": "summarized"},
    messages=[{"role": "user", "content": prompt}],
) as stream:
    for event in stream:
        match event.type:
            case "content_block_start":
                print(f"\n[{event.content_block.type}]")
            case "content_block_delta":
                delta = event.delta
                match delta.type:
                    case "thinking_delta":
                        print(delta.thinking, end="", flush=True)
                    case "text_delta":
                        print(delta.text, end="", flush=True)
```